**Can I keep my hard-coded agent and memory store IDs when switching to a self-hosted server?**

*Our config has IDs from hosted Claude Managed Agents. I was hoping to change the server address and be finished.*

Those IDs need replacing. A self-hosted Claude Managed Agents server has its own database and starts empty, and you can't import resources or past sessions from the hosted service. Create your agents, skills, vault credentials, and memory stores again on your server, and then update the IDs in your client's config.

When you check the result, look in the right place. Resources on a self-hosted server don't appear in the Claude Console. View them in the console on your server.